**Automating Access bundle contents for Claude Tag**

*When one of our teams adds a GitHub repository, somebody edits the Claude Tag Access bundle by hand. I'm told there's an API now. What can it touch, and is it generally available?*

On December 3, 2026, the Claude Tag API gained endpoints for two parts of an Access bundle: its GitHub repositories and its plugins. For each, you could read what the bundle holds and replace it. They weren't generally available. They shipped in beta for Claude Enterprise organizations, and they came with this beta header:

```
experimental-claude-tag-2026-10-21
```

The date inside the header (October 21, 2026) is earlier than the December 3 announcement, so copy the value exactly as written.